Over several years, an online furniture shop has piled up messaging code: order emails go through SendGrid, and some alerts come from scripts a former employee wrote. Helen, the new staff engineer, has been asked to move everything to one notification service and first needs to know what exists and where each piece would land.

For a move to Knock, the Knock plugin for Claude includes the `knock-migrate-to-knock` skill. It investigates existing messaging infrastructure in a codebase and recommends how that infrastructure maps to Knock. The skill is meant for migrations from Braze, Courier, Customer.io, Iterable, SendGrid or custom notification code. Helen's shop has two of those cases, SendGrid and custom code, so both halves of her setup are within its stated uses. She gets the skill by adding the Knock plugin from the Claude plugin marketplace on claude.com.